Dmitri, an accountant setting up a new computer, picks his exported zip and sees **Couldn’t unpack this export**, with the code `UNPACK_FOLDER_BLOCKED` under the message.

The error concerns a working folder on the new device. When a user chooses an export file to import, Claude Desktop on third-party (3P) unzips it into a folder named `import-bundles` inside the user's application-data directory. If the app can't use that folder, for example because Dmitri's account can't open it, the import wizard shows this message and code.

His first move is to wait a moment and choose the same file again. If the message comes back, he asks his administrator to fix the `UNPACK_FOLDER_BLOCKED` error, a procedure that involves deleting `import-bundles` on his device while the app is fully quit.